**One-liner to OCR a scan with Claude?**

*No script, no SDK. `scan.pdf` is in my current directory and `ant` is installed.*

Anthropic's `ant` CLI can do it in one `messages create` call. Build a user message with two content blocks: a `document` block whose base64 `data` is an `@` reference to the file, and a `text` block with the instruction.

```sh
ant messages create --model claude-opus-5-6 --max-tokens 1024 \
  --message '{role: user, content: [
    {type: document, source: {type: base64, media_type: application/pdf, data: "@./scan.pdf"}},
    {type: text, text: "Extract the text from this scanned document."}
  ]}'
```

Because `--message` is a structured flag, `ant` replaces `"@./scan.pdf"` with the file's contents, and it base64-encodes binary files such as PDFs automatically. Keep the quotes around the reference.